A knitting-pattern resizer gives shaky stitch counts, and its maintainer wants Claude to work through the arithmetic before answering. The Java service runs on a Claude model from before the 4.6 generation and is staying on it for now.

For these older models, the Claude API enables thinking with a fixed token budget, set in the Java SDK through `ThinkingConfigEnabled` and its `budgetTokens(N)` method. Two limits apply to N: it must be at least 1024, and it must be less than `maxTokens`. With `maxTokens` at 8000, a budget of 3000 satisfies both, whereas 500 is too small and 8000 is too large.

```java
.maxTokens(8000L)
.thinking(ThinkingConfigEnabled.builder().budgetTokens(3000).build())
```

This form belongs to the older models. It is deprecated on Opus 4.6 and Sonnet 4.6 and returns a 400 on Fable / Mythos 5/5.1/5.2, Opus 4.7+ and Sonnet 5+, where `ThinkingConfigAdaptive` is used.